A developer at a furniture manufacturer is planning the rollout of a product-design assistant. The draft plan has no line for storage and assumes that Anthropic staff will look at anything flagged. The company is eligible for Enterprise Frontier Safeguards, and under that Messages API feature both assumptions are wrong.

Enterprise Frontier Safeguards gives Zero Data Retention (ZDR) to eligible organizations that use Claude's most capable models. Sealed Safety Data, meaning the encrypted copies of prompts and responses, is written to storage that the organization owns, so the plan needs that storage. Anthropic Human Review is always off. Automated safety monitoring still finds and flags cases, and the manufacturer's own team reviews them, so the plan also needs reviewers.